**`claude -p --environment` and `claude -p --cloud`: accepted credentials**

`claude -p ... --environment` creates a Claude Code cloud session in a self-hosted environment, and `claude -p ... --cloud` posts a follow-up to an existing session. Both calls authenticate with a claude.ai OAuth token. Neither accepts an API key such as `sk-ant-xxxxx`. Self-hosted environments, where cloud sessions run on a runner image you build and maintain, are in public beta on Team and Enterprise plans.

```bash
claude -p "$TURN1" --environment "$CLAUDE_TEST_ENVIRONMENT_ID" --output-format json < /dev/null
claude -p "$TURN2" --cloud "$SESSION_ID" --output-format json < /dev/null
```